The life of a Workload Identity Federation (WIF) rule on Claude Platform runs through creation, lookup, change and retirement. Reading or changing one rule over HTTP takes `GET` or `POST`, respectively, on `/v1/organizations/federation_rules/{rule_id}`. In Python, the other steps are `create(...)`, `list(...)` with or without `issuer_id="fdis_..."`, and `archive("fdrl_...")`. The Anthropic SDK groups those three methods under `client.organization.federation.rules`, and they need an `org:admin` OAuth token.

```python
client = anthropic.Anthropic()

rule = client.organization.federation.rules.archive("fdrl_01ABCDEFabcdef0123456789XY")

print(f"id: {rule.id}")
print(f"archived_at: {rule.archived_at}")
```